**Domain lookup in Common Room's Prospector: `eq` or `like`?**

Use `eq`. According to the prospect skill in the Common Room plugin, a company is found by domain by querying the `ProspectorCompany` object type, which holds companies not yet in Common Room, with `groupWebsite` `eq` the domain. That is an exact match, and the skill warns that `like` returns unrelated companies.

The rule applies, for example, in a lookalike search when the reference company isn't in Common Room. There the skill has Claude run the `groupWebsite` exact match and request `description`, `employees`, `revenueRange`, `subIndustry`, `technologies` and `location`, falling back to web search only if the query returns nothing.